The subpoena-triage skill in Anthropic's claude-for-legal litigation-legal plugin includes a caution about objection deadlines in its rule-research step. It says these deadlines "often run from the EARLIER of the compliance date or a fixed number of days after service". The wording is "often", not always: the skill treats the rules it outputs as starting-point heuristics and has Claude research the actual rule for the forum and subpoena type.